**Pulling a token from the environment into an MCP config file**

You can supply credentials to a Model Context Protocol (MCP) server defined in `.mcp.json` without typing the value into the file. When the Claude Agent SDK uses the configuration below, the token is filled in at runtime from the `API_TOKEN` environment variable:

```json
{
  "mcpServers": {
    "secure-api": {
      "type": "http",
      "url": "https://api.example.com/mcp",
      "headers": {
        "Authorization": "Bearer ${API_TOKEN}"
      }
    }
  }
}
```

A command-launched server gets the same treatment in its `env` block, for instance `"env": {"API_KEY": "${API_KEY}"}`. Both rely on the `${...}` syntax for environment variable expansion.